`stop_reason.type` and `stop_details.type` are the two fields that identify a refused turn in Claude Managed Agents. If the value of either is `refusal`, treat the turn as refused. They are checked when the `session.status_idle` event reports the end of the turn. The Python function below takes the two objects as dictionaries and allows for `stop_details` being null.

```python
def turn_was_refused(stop_reason, stop_details):
    return (
        (stop_reason or {}).get("type") == "refusal"
        or (stop_details or {}).get("type") == "refusal"
    )
```